Auto-instrumentation for FastAPI, httpx, asyncpg and SQLAlchemy is what Pydantic's plugin in the Claude marketplace advertises for Python projects. According to the listing, coverage extends beyond these four libraries, though the others are not named there. The instrumentation is part of adding Logfire observability to a Python application, and the plugin that provides it is named Logfire.